# Sequence: how the corporate-legal cold-start interview closes

The cold-start-interview skill in Anthropic's claude-for-legal corporate-legal plugin writes a practice profile, the config file holding the user's setup answers. It then directs Claude through these steps.

**First, an offer.** Claude asks "Want to see what I can help with?" and, on a yes, shows a specific list of what the plugin does best. The single offer addresses two gaps: the user does not know what to do first, and does not know what the plugin can do. If the user already named a concrete first task during the interview, this step is skipped.

**Second, the research connector prompt.** The user is asked to connect a research tool before the first diligence extraction or consent. With no tool, every citation is flagged as unverified. With one, citations are verified against a current database. Cowork users connect under Settings → Connectors, and Claude Code users authorize when a skill prompts them.

**Third, the summary.** It lists the active modules and flags thin or ambiguous answers. If M&A is active and no seed documents were provided, it asks for a request list and a prior issues memo. M&A users are also pointed to `/corporate-legal:cold-start-interview --new-deal`, which adds deal-specific context on top of the house approach, and are told which M&A skills are available: diligence extraction, deal team summaries, material contracts schedule, closing checklist and post-closing integration.

**Fourth, a note on changeability.** The profile is plain text at `~/.claude/plugins/config/claude-for-legal/corporate-legal/CLAUDE.md` and can be edited directly. Three options also change it:

```
/corporate-legal:cold-start-interview --redo
/corporate-legal:cold-start-interview --module [m&a | board | public | entities]
/corporate-legal:cold-start-interview --check-integrations
```

They run a full re-interview, add or refresh one module, and re-check what is connected, in that order.